**Authenticating to a collector without issuing new tokens**

Marek operates his fintech company's OpenTelemetry collector, which rejects unauthenticated data. He doesn't want to hand every developer another secret just so Claude Code in the terminal can report.

In the Enterprise Admin Console, he can set **Collector authentication** to **Reuse the inference credential**. Claude Code then sends the collector the bearer token, if there is one, that comes from the organization's **Helper script**, the gateway's sign-in, or the identity provider.

That token can also make model requests as the developer, so the option is meant only for a collector that the organization operates itself, as Marek's team does. He should also expect gaps: once the token expires, Claude Code sends data without a valid token until the next model request, and whatever the collector refuses is lost. With in-app Google sign-in, no token is sent at all.